Evidence for Claude's statements can be requested at two different moments. Ask for it alongside the answer, and every claim arrives with a quote and source that an auditor can follow. Ask for it once the response exists, and Claude searches for a quote that backs each claim and must retract whatever it cannot support. Both approaches belong to verifying with citations, one of the basic strategies for minimizing hallucinations, which are wrong or context-contradicting statements. Critical information should be validated even so.